If you want to stop Anthropic from decrypting a Claude Platform workspace's data while keeping a way back, revoke or disable the workspace's key rather than delete it. A disabled key can be enabled again, and revoked access can be given back to Anthropic. A deleted key can't be recovered by undoing the deletion. The key in question is the customer-managed key (CMEK) that you hold in your key management service, which you can get through Enterprise Data Controls or the beta Enterprise Frontier Safeguards.